A QA tester is building a harness in which Claude opens files on a desktop with two quick presses of the left mouse button. Some requests arrive with a screen position and some arrive without one, and he suspects the second kind is broken.

Both kinds are valid. In the Claude Messages API, the block is `ComputerDoubleClickToolUseBlock`, identified by `name: "double_click"` and `toolset_name: "computer"`. Its input, `ComputerDoubleClickInput`, double-clicks the left mouse button at the specified (x, y) pixel coordinate. If `coordinate` is omitted, the double-click happens at the current cursor position.

An input with a position looks like this:

```json
{ "coordinate": [320, 180] }
```

Here 320 is pixels from the left edge and 180 is pixels from the top edge. When `coordinate` is absent, his harness should double-click wherever the cursor already is.